Lena's whiteboard site sends a header that stops other pages from framing it. To show the whiteboard inside Claude she added `https://claude.ai` to that header, but the frame remains empty.

A website embedded in an MCP App that restricts framing has to allow two origins in the `frame-ancestors` directive of its `Content-Security-Policy` response header. One is `https://claude.ai`. The other is the connector's sandbox host, the `claudemcpcontent.com` subdomain that serves the app's view. Browsers check the directive against every frame above the site, so leaving out either one prevents loading.

```text
Content-Security-Policy: frame-ancestors https://c3d80a4ed901ee05b21755a88273b4a4.claudemcpcontent.com https://claude.ai
```

Lena replaces `c3d80a4ed901ee05b21755a88273b4a4.claudemcpcontent.com` with her connector's own sandbox host. The whiteboard can then render once the `frameDomains` list that Claude reports to the view covers its origin.